**Q: What metrics come back per row from Anthropic's token usage by dimension API, and what is it sorted on if I don't choose?**

Every row from `GET /v1/organizations/analytics/usage` (beta) has a `usage` object with these fields:

- `uncached_input_tokens`: uncached input tokens processed
- `cache_creation`: input tokens for cache creation
- `cache_read_input_tokens`: input tokens read from the cache
- `output_tokens`: output tokens generated
- `total_tokens`: the count across all token types
- `requests`: API requests in the row's scope, a number or null (for sandbox or code-execution events, execution spans)
- `server_tool_use.web_search_requests`: web search requests made

The default `order_by` is `total_tokens`, so rows are sorted on that value unless you choose otherwise. Access requires a Claude API key with the `read:analytics` scope or an Admin API key.